**Q: I already have the product image URL from my store. Can't canva-creator just pass that into the Canva autofill image field?**

No. According to the canva-creator skill in Anthropic's small-business plugin, `asset.id` is the only value that works in an autofill image field, meaning an image slot that Canva fills in on a template. An empty string, a URL, a file path or a stale ID fails silently: Canva renders its stock landscape graphic instead of the photo.

Missing photos are therefore uploaded first, and the upload job is polled:

```
POST /v1/asset-uploads
GET /v1/asset-uploads/{job_id}
```

Claude keeps polling until `status == "success"`, then records `asset.id` from the response for use in the autofill field.